**Worked example: one question traced through an MCP client**

The example application in the Claude Academy course on Claude with Google Cloud's Vertex AI is a Python CLI that reaches a Model Context Protocol (MCP) server through a custom client class. That class has two essential methods: `list_tools` retrieves all of the server's available tools, and `call_tool` runs a specific one.

Suppose a user starts the main application and asks Claude, "What is the contents of the report.pdf document?" The expected flow has five steps:

1. The application sends Claude the list of available tools, which the client's `list_tools` method supplies.
2. Claude decides to use the `read_doc_contents` tool, one of the tools on the example server.
3. The client calls that tool on the MCP server.
4. The server returns the document's contents.
5. Claude responds with the information.

Step 3 is the job of `call_tool`. The method receives the tool's name and a dictionary of input parameters, which Claude provides. It hands both to the `call_tool` function of the session, the MCP Python SDK's connection to the server, and returns the result:

```python
async def call_tool(
    self, tool_name: str, tool_input: dict
) -> types.CallToolResult | None:
    return await self.session().call_tool(tool_name, tool_input)
```

For this question, `tool_name` is `read_doc_contents`.

The CLI code never handles low-level connection details during the exchange. It uses the MCP client at two points, once to list tools and once to call a tool, and the client bridges the gap between the application and the server both times.